Ingrid, a consultant, has just joined a project at a utility company and inherited a build and release setup she has never seen. She would like an AI agent to help her take inventory, and she needs to know which lookups are on offer.

The client runs CloudBees Unify, a DevSecOps platform for building, releasing and securing software. Besides its automation and feature flag tools, the CloudBees Unify MCP Server on the Claude marketplace lists these:

```
actions_list
branches_list
controllers_list
controllers_data_get
endpoint_add
endpoint_list
extensions_list
```

Five end in `_list`, covering actions, branches, controllers, endpoints and extensions. Controllers have a second tool, `controllers_data_get`, and so do endpoints, with `endpoint_add`. The connector's tool access can be scoped per request, so Ingrid's inventory request could include the listing tools and leave out `endpoint_add`.